# Three-Tier Isolation in the Valuation Reviewer Template

Anthropic's GitHub repository anthropics/financial-services contains a Claude Managed Agent template called Valuation Reviewer, kept in the directory `managed-agent-cookbooks/valuation-reviewer`. Its job has three parts: it ingests GP packages (valuation material supplied by a fund's general partner), runs a valuation template, and stages reporting for LPs, the fund's limited partners.

The design starts from one assumption, which is that GP-provided valuation packages are untrusted. The template therefore splits the work across three tiers, and only one of them touches the untrusted documents.

**The reading tier.** `package-reader` is the tier exposed to the GP documents. Its tools are limited to `Read` and `Grep`, and it has no connectors. What it returns is JSON that is capped in length and validated against a schema.

**The orchestrating tier.** `valuation-runner` / Orchestrator does not touch the untrusted documents. It holds `Read`, `Grep`, `Glob` and `Agent`, and it is the only tier with a connector: portfolio, in read-only mode.

**The writing tier.** `publisher` is labeled the Write-holder. Like the orchestrating tier, it stays away from the untrusted documents. Its tools are `Read`, `Write` and `Edit`, it has no connectors, and it produces the file `./out/lp-pack-<fund>.xlsx`.

Laid side by side, the three tiers keep three capabilities apart. Contact with untrusted GP packages belongs to `package-reader`, access to the portfolio connector belongs to `valuation-runner` / Orchestrator, and the `Write` and `Edit` tools belong to `publisher`. No tier holds more than one of the three.